**Q: I'd like to extend the Sentry triage Managed Agents quickstart with a memory store, and maybe a second vault. How do I add one and get its ID in my code?**

In the Sentry triage quickstart from anthropics/claude-quickstarts, a new resource is one more file. Create `memory_stores/<name>.yaml` for a memory store, or another `vaults/<name>.yaml` for a vault, and add it to the `ant apply` line in `setup.sh`. As shipped, setup runs:

```
ant apply --yes agents environments vaults
```

The new resource's ID lands in `claude-lock.json`, the file where the IDs of the agent, environment and vault are recorded. Read it with `lockfile_id()`, the way `deploy.py` does.